An operations director at a security company has three defensive tools built on Claude ready for customers, and she hopes to clear them all with a single form. Under Anthropic's Cyber Verification Program (CVP), that won't work, because each service or product an organization offers needs its own approval. Approval for one tool does not cover the other two.

There is also an order to follow. Her organization must first be approved for a CVP tier. Once it is, she can apply in the Verification Portal with a constrained product application, the kind meant for products whose customers use them for defensive security work but can't direct the model or see its raw output. Her plan therefore starts with tier approval for the company and continues with a separate approval for each of the three tools.